**Events that continue after the collector is removed**

A removed OpenTelemetry collector may go on receiving events from Cowork sessions that began earlier on users' computers. A replacement collector, saved shortly afterward, may receive events with content from chats and Cowork cloud sessions that were running at the time, and this can last until each one stops running. Both can follow use of the Clear button, which Team and Enterprise admins find under Monitoring in the Data and privacy settings to remove Cowork's collector settings.